**Q: Quick sanity check before I write this: with the Zoom Meeting SDK's Component View on the web, I detect a dropped connection through a `connection-change` event on the client?**

Yes. In Component View, you register a handler with `client.on('connection-change', ...)`, and the handler receives a payload. According to the error-code reference in the Zoom plugin from Anthropic's knowledge-work-plugins repository, `payload.state === 'Closed'` signals a closed connection, and `payload.reason` gives the reason:

```javascript
client.on('connection-change', (payload) => {
  if (payload.state === 'Closed') {
    console.error('Connection closed:', payload.reason);
  }
});
```

The state being checked is the string `'Closed'`. Client View, the SDK's other web view, works differently: it uses `ZoomMtg.inMeetingServiceListener('onMeetingStatus', ...)` with numeric status values.